**The Anatomy of the inbox-manager Digest**

Anthropic's Small Business plugin, kept in the GitHub repository anthropics/knowledge-work-plugins, includes a skill called inbox-manager that sorts a business owner's email. Its reference file, `digest_format.md`, describes the digest, the summary that the owner reads after the sorting. The file calls the digest "the product" and treats everything else the skill does as upstream of it. The target reading time is ninety seconds. According to the reference, a digest that takes longer shows that the triage was too loose, not that the format was too tight.

Seven parts make up the digest, in this order:

1. A one-line headline stating how much came in and how much needs the owner
2. Needs you
3. Drafted and waiting
4. Handed off
5. Covered by someone else
6. Handled
7. The approval prompt

Importance rather than arrival time decides the order. The skill tells Claude that needs-you items always go first, since chronological order buries the item that matters. Within that group the ranking is by consequence, and each entry states the ask in one line along with what happens if it waits.

The full text of the drafted replies is not one of the seven parts. Draft bodies follow underneath the digest, in the same order as the drafted list, which keeps the digest skimmable and still lets the owner read any draft before approving. In the artifact rendering, each draft body is a copy block, the copy-button component from the style guide. An owner can therefore copy a single reply and send it by hand without approving the whole batch.